**The express setup endpoint**

The setup endpoint in express admin setup for Enterprise Managed Auth (Claude Team and Enterprise plans) accepts a `PUT` from Claude carrying `ema_issuer`. It stores that URL as the only trusted issuer of the token's workspace, turns on Enterprise Managed Auth, and returns the tenant ID as `aud_tenant` if the connector's product uses one. Where several issuers are allowed, administrators add the others in the product's admin settings.

```http
PUT /ema/trusted-issuer HTTP/1.1
Host: auth.example.com
Authorization: Bearer setup-access-token
Content-Type: application/json

{"ema_issuer": "https://identity.anthropic.com/issuers/<issuer-id>"}
```